A freelance developer building a virtual book club app notices that the participant list never changes: people arrive and leave, mute themselves, turn cameras on, and the screen stays frozen.

The cause is that the Zoom Video SDK for Web is event-driven. The web reference in the partner-built Zoom plugin (anthropics/knowledge-work-plugins) says an app must subscribe with `client.on()` to five events. `user-added` fires when a participant joins, `user-removed` when one leaves, and `user-updated` when a state such as mute or video changes. `peer-video-state-change` reports another participant's video turning on or off. `connection-change` reports the connection, with `payload.state` taking values such as 'Connected', 'Closed' or 'Reconnecting'.

```javascript
client.on('user-added', (payload) => {
  console.log('User joined:', payload);
});
client.on('user-updated', (payload) => {
  console.log('User updated:', payload);
});
client.on('connection-change', (payload) => {
  // payload.state: 'Connected' | 'Closed' | 'Reconnecting' | etc
});
```